Saving the `phases` list from `workflow_run.created` pays off later in a Claude Managed Agents (beta) dynamic workflow run. A logger that wants to print which phase just began receives only two identifiers, `workflow_run_id` and `workflow_run_phase_id`. It searches the saved list for an entry with that `id`, which today is always present, prints its `name`, and prints the raw id if the search fails. The nameless event that requires this lookup is `workflow_run.phase_started`.